**How long does the Claude Files API keep uploads?**

*Upload to `/v1/files`. When does it go away? ZDR or HIPAA eligible?*

A file uploaded through the Claude Files API stays until you explicitly delete it or it reaches its configured expiration. The Files API is not eligible for zero data retention (ZDR), neither Legacy ZDR nor Enterprise Frontier Safeguards ZDR, and it is not eligible for HIPAA readiness.

Don't count on the API to block an upload under either arrangement. With ZDR, data handled by the Files API falls outside your arrangement and follows the feature's own retention policy. With HIPAA readiness enabled, protected health information should not go through `/v1/files`.